**Which password spelling a Zoom web join call needs**

A developer passing a meeting password to a join call in the Zoom Meeting SDK for Web has to match the field's capitalization to the integration in use. The embeddable Component View takes an all-lowercase name, and the full-page Client View takes a name with a capital W in the middle. This is listed as the "passWord" typo among common issues in the zoom-meeting-sdk-web skill, which belongs to the partner-built Zoom plugin in anthropics/knowledge-work-plugins. The names are `password` for Component View and `passWord` for Client View.

```javascript
await client.join({ signature, sdkKey, meetingNumber, userName, password }); // Component View
ZoomMtg.join({ signature, meetingNumber, userName, passWord });              // Client View
```